**How to write a moderation function in Python with Claude**

These steps reproduce the Python code of the Claude Cookbook recipe "Building a moderation filter with Claude" (published March 3, 2024). The result is a function that asks Claude to label a piece of user text as ALLOW or BLOCK.

1. Install the Anthropic Python SDK. In a notebook, run `%pip install anthropic`.
2. Create the client and choose the model. The recipe uses `claude-haiku-5-5`.

```python
from anthropic import Anthropic

client = Anthropic()
MODEL_NAME = "claude-haiku-5-5"
```

3. Define `moderate_text`, which takes the text to judge and a string of guidelines.

```python
def moderate_text(user_text, guidelines):
    prompt_template = """
You are a content moderation expert tasked with categorizing user-generated text based on the following guidelines:
{guidelines}
Here is the user-generated text to categorize:
<user_text>{user_text}</user_text>
Based on the guidelines above, classify this text as either ALLOW or BLOCK. Return nothing else.
"""
    prompt = prompt_template.format(user_text=user_text, guidelines=guidelines)
    response = client.messages.create(
        model=MODEL_NAME,
        max_tokens=1024,
        output_config={"effort": "low"},
        messages=[{"role": "user", "content": prompt}],
    )
    return "".join(block.text for block in response.content if block.type == "text").strip()
```

Inside the function, `prompt_template.format` puts both arguments into their placeholders, so the finished prompt contains your rules followed by the submission. The request sends that prompt as a single user message, with `max_tokens=1024` and with effort set to low through `output_config={"effort": "low"}`.

The return line selects content blocks by type. A response's `content` is made of blocks, and it may start with a thinking block ahead of the answer. Joining only the blocks whose `type` is `"text"` and calling `.strip()` leaves the label without the thinking block or surrounding whitespace.

4. Call the function with a comment and a guidelines string that lists a BLOCK CATEGORY and an ALLOW CATEGORY.